Claude API model IDs for the Claude 4.6 generation and later follow a dateless pattern built from a model name, a major version and an optional minor version:

```text
claude-{name}-{major}[-{minor}]
```

The square brackets mark the segment that can be absent. IDs with a minor version include `claude-sonnet-4-6`, `claude-opus-4-6`, `claude-opus-4-7` and `claude-opus-4-8`. Claude Sonnet 5 and Claude Opus 5 are major-version releases, so their IDs leave the minor segment out: `claude-sonnet-5` and `claude-opus-5`.